# Decision Guide: Where a Change Belongs in commerce-agents

The anthropics/commerce-agents repository implements two roles on Claude, a shopping agent and a merchant agent, each on three paths. Its CLAUDE.md indicates where a given edit should go.

**Is it code that both roles use?** It belongs in `commerce-common/commerce_common/`.

**Is it specific to the shopping role?** Look in `shopping-agent/core/shopping_agent/`, the home of that role's types, config, prompt, `tools/`, gates, enrichment, executor and `StorefrontBackend`.

**Is it specific to the merchant role?** Use `merchant-agent/core/merchant_agent/`, which mirrors the shopping core and also contains `changes.py` and `analysis.py`.

**Does it concern one path only?** Each role has a directory per path:

| Path | Directory | Contents |
|---|---|---|
| Messages API | `runtime-messages-api/` | `ShoppingAgent`, `MerchantAgent`, the merchant analysis delegate |
| Claude Agent SDK | `runtime-agent-sdk/` | each agent as `ClaudeAgentOptions`, with a console |
| Managed Agents | `managed-agents/` | the manifest directory with the derived `system.md`, and the role's MCP server |

**Is it a rule for the model rather than code?** A single model owns the conversation, and the deciding question is how often the rule applies. The answer places it in a tool description, the prompt or a skill. Skills sit in each role's `skills/` folder, which has five flows with one `SKILL.md` apiece.

**Did the edit touch prompt text, a tool description, a skill or a fence notice?** Then `system.md` has to be re-derived. `scripts/check.py` makes the comparison and is the final step of the standard check:

```bash
ruff check . && ruff format --check . && pytest && python scripts/check.py
```

Running `python scripts/verify_all.py` adds deploy dry runs and web builds.

**Is it a new module?** CLAUDE.md and the module's README are updated along with it.